# Code Review: A Download Loop for Claude Managed Agents Outputs

A teammate submitted this Python loop, which saves the files from a Claude Managed Agents session once the `session.status_idle` event arrives. `files` is the result of a session-scoped `client.beta.files.list` call.

```python
for f in files.data:
    if not f.downloadable:
        continue
    file_content = client.beta.files.download(f.id)
    file_content.write_to_file(f.filename)
```

**Keep:** the two-call save is right. `client.beta.files.download(f.id)` retrieves the content, and `write_to_file` on the returned object stores it at the path given.

**Must change:** the path argument. A session file's `filename` is untrusted, so it should not determine where your code writes. Derive the path from `f.id`, and place it in a directory named for the session. The filename can still be printed as a label.

**Should change:** the listing runs once, immediately on idle. Indexing trails that event by about 1-3 seconds, so an empty first result needs one or two more attempts.

Revised version:

```python
import os
import time

out_dir = os.path.join("session_files", session.id)
os.makedirs(out_dir, exist_ok=True)

for attempt in range(3):  # first try plus two retries
    files = client.beta.files.list(
        scope_id=session.id,
        betas=["managed-agents-2026-04-01"],
    )
    if files.data:
        break
    time.sleep(2)

for f in files.data:
    if not f.downloadable:
        continue
    file_content = client.beta.files.download(f.id)
    out_path = os.path.join(out_dir, f.id)
    file_content.write_to_file(out_path)
    print(f"Saved {f.filename} to {out_path}")
```

One caveat on the retry: mounted inputs are listed too, so in a session that has them, `files.data` may be non-empty before outputs arrive.